**Quick questions and big jobs both count toward usage limits**

Marisol runs a small bakery. She asks Claude short questions about ingredient swaps during the day, and on Sundays she hands it the job of building a supplier cost spreadsheet. She has been assuming that only one of those habits uses up her Pro plan.

Both do. Her account has the unified Claude experience, in which chat and Claude Cowork (which handles multi-step work such as reports and spreadsheets) share a single conversation. Everything she does with Claude counts toward her plan's usage limits, from a one-line question to a finished file. She can see where she stands in **Settings > Usage** at claude.ai/settings/usage.

The unified experience is available on Pro, Max, and Ultra plans on web, desktop, and mobile, and on Team and Enterprise plans where **Chat and Cowork unified** is turned on.